# Names, Display Names and IDs of Custom Agent Skills

Three different labels attach to a custom Agent Skill on the Claude API, and each follows its own rules.

The first label is written by the author. A custom Skill is a directory whose required file, `SKILL.md`, opens with YAML frontmatter holding a `name` and a `description`; scripts and other resources can accompany it. At upload time, `SKILL.md` has to be at the upload root or at the top of one enclosing folder.

```yaml
---
name: invoice-checker
description: Checks invoice totals against their line items.
---
```

The `name` is tightly constrained. It may use lowercase letters, numbers and hyphens and nothing else, it stops at 64 characters, and it cannot include XML tags or the reserved words `anthropic` and `claude`. The `description` cannot be empty, cannot include XML tags, and has a ceiling of 1,024 characters.

The second label, `display_name`, is optional at creation. Left out, it is derived from the `name` in `SKILL.md`. Set explicitly, it can run to 255 characters, and two Skills in one workspace are allowed to share the same value.

The third label is the ID, such as `skill_01AbCdEfGhIjKlMnOpQrStUv`, which requests pass as `skill_id`. Since display names can repeat, the ID is the value to use when code must pick out one Skill.

Listing Skills in the Python SDK shows the second and third labels side by side, along with the Skill's origin:

```python
client = anthropic.Anthropic()

for skill in client.skills.list():
    print(f"{skill.id}: {skill.display_name} (source: {skill.source.type})")
```

With no arguments, the call covers everything available to the workspace, meaning Anthropic's pre-built Skills as well as custom ones. Passing the `source` parameter filters by type, so `client.skills.list(source="custom")` returns only the custom Skills.